**Running `git status` against the files Claude is editing**

Checking Claude's work with a command such as `git status` or `npm test` doesn't require leaving Claude Desktop. The Code tab has a pane that opens in the session's working directory, which means your commands act on the very files Claude is changing. On both macOS and Windows, Ctrl+\` brings it up, and the **+** above it adds another tab (choose **Terminal** if a menu appears). This pane is the integrated terminal, which you can also reach by selecting **Terminal**.